**I've always treated `OTEL_LOGS_EXPORTER` as a no-op for the self-hosted Claude Managed Agents server. Still true on 0.20.0?**

That was the case on 0.18.0, which ignores the variable. Release 0.20.0 acts on it, with these results:

- With `otlp`, the server log is sent to your OpenTelemetry collector. Lines in that log can identify people.
- `console` and `none` are the other values that the server accepts.
- Any value besides `otlp`, `console`, or `none` keeps the server from starting.

A leftover value can therefore either ship logs you didn't mean to export or block startup. Unless you actually want to export the server log, unset `OTEL_LOGS_EXPORTER` for the new release.